# The `content` field of an MCP tool result

`content` on a Model Context Protocol (MCP) tool result is a list of blocks that can be of different types, not a single string. The Rust client in the "Build an MCP client" tutorial, docs version 2026-07-28, passes only the text blocks on to Claude. It keeps each block that `as_text()` recognizes, drops the others and joins the remaining strings with newlines into one payload.

```rust
let mut payload = tool_result
    .content
    .iter()
    .filter_map(|block| block.as_text().map(|text| text.text.as_str()))
    .collect::<Vec<_>>()
    .join("\n");
```